A `serverCommand` entry in `allowedMcpServers` is what lets a plugin's local MCP server start in Claude Code while **Allow local MCP servers** is off in the Enterprise Admin Console. The requirement covers plugins that the computer's managed settings turn on. The entry belongs in the computer's list, or in the console JSON's list if the admin has one. A server in `managed-mcp.json` whose command or arguments contain `${VAR}` needs an entry in that same list.